**What the Datadog plugin can query**

The Datadog plugin for Claude Code, which is in preview, lets users query their Datadog data through natural conversation. Its listing in the Claude plugin marketplace names four kinds of data: logs, metrics, traces and dashboards. The list ends with "and more", so those four are not presented as the complete set. Queries are handled in Claude Code by way of the plugin's preconfigured Datadog MCP server.